**Two `tool_use` blocks, same tool: treat them the same?**

*My handler for the Claude Messages API answers every slow call with `status: "running"`, based on tool name alone. Programmatic tool calling is on.*

The name isn't enough. Check each block's `caller` field first. When `caller` names code execution, the call came from code that Claude wrote, through programmatic tool calling, and it can't be async. A running result is therefore the wrong answer for it.

Give that call a final result, and do it within about 4 minutes, which is how long the code waits. Your handler can keep using running results, followed later by a second `tool_result`, for calls that Claude made directly to a custom tool.